**Two colleagues, two different lists**

At a real-estate listings company, Priya builds an agent that drafts property descriptions and tells Tom to open it in the browser. Tom signs in to the same server and can't find it, although both of them see identical environments.

Their self-hosted Claude Managed Agents console, the server's browser interface, is applying role rules. A person's role determines what it shows, just as it does in the API:

* Administrators see everything on the server.
* People with the `developer` or `user` role see every environment. For agents, sessions, vaults, memory stores, and skills, they see only what they created under their own sign-in.

Tom has the `developer` role, which explains both observations. The environments are visible to everyone in these roles, while Priya's agent was created under her sign-in. An administrator would see it.